**Top effort or no thinking: Claude Opus 5 makes you pick**

Claude Opus 5 cannot combine the effort levels `xhigh` or `max` with thinking turned off; the Claude API returns a 400 for either pairing. A request builder that exposes both options should check them together. If the user wants no thinking, keep `output_config.effort` at `high` or below. If the user wants `xhigh` or `max`, leave thinking on. The setting that is restricted in this way is `"thinking": {"type": "disabled"}`.